Temporary admin access to a client's cloud account is what a developer at a puzzle-publishing tool plans to request, so that she can generate an encryption key there on the client's behalf.

Enterprise Frontier Safeguards (EFS) on Claude Platform divides this optional work differently. The customer creates a new key in their own cloud account, following Anthropic's customer-managed key guide for AWS KMS, Google Cloud KMS or Azure Key Vault, and sends the key's details to the vendor. The customer skips the guide's parts headed "In Claude" and anything about the Claude Console, since the vendor handles those.

The vendor registers the key with Anthropic, which then uses it to encrypt certain data at rest. Registering requires the Organization Admin role and access to customer-managed keys, and during the beta it starts with a conversation with the Anthropic account team.